`created_at`, `updated_at` and `archived_at` are the three time-related read-only attributes of the `anthropic_beta_agent` data source, which reads a Claude Managed Agents agent in the Anthropic Terraform provider. Both `created_at` and `updated_at` are String timestamps in RFC 3339 format. The String `archived_at` records when the agent was archived, and it is null for an agent that is not archived.

```hcl
output "agent_updated_at" {
  value = data.anthropic_beta_agent.example.updated_at
}
```